A grocery delivery startup runs an agent on Claude Haiku 4.5 that reworks driver routes through many small steps. The steps go quickly, but the developer wants a stronger model to shape the plan and needs to know which ones are allowed.

The advisor tool (beta) fits: a faster executor model, the one doing the task, consults a higher-intelligence advisor model mid-generation. A Claude Haiku 4.5 executor accepts these 17 advisors:

- **Mythos:** `claude-mythos-5-2`, `claude-mythos-5-1`, `claude-mythos-5`
- **Fable:** `claude-fable-5-2`, `claude-fable-5-1`, `claude-fable-5`
- **Opus:** `claude-opus-5-6`, `claude-opus-5-5`, `claude-opus-5`, `claude-opus-4-8`, `claude-opus-4-7`, `claude-opus-4-6`
- **Sonnet:** `claude-sonnet-5-6`, `claude-sonnet-5-5`, `claude-sonnet-5`, `claude-sonnet-4-6`
- **Haiku:** `claude-haiku-5-5`

On the Messages API, the developer sets the top-level `model` to `claude-haiku-4-5-20251001` and puts one of these IDs in the `model` field of an `advisor_20260301` tool definition.